**Q: How do I control the short text that `/help` shows for my Claude Code slash command? Right now it's showing the opening line of my prompt.**

You are seeing the default. The `description` field in a command's YAML frontmatter, the configuration block between `---` lines at the top of the Markdown file, sets the brief description shown in `/help`. It is a string, and when it is absent the description defaults to the first line of the command prompt. The command-development skill in Anthropic's plugin-dev plugin gives this example:

```yaml
---
description: Review pull request for code quality
---
```

As a best practice, the skill recommends a clear, actionable description under 60 characters.